Some policy lines resist a simple check. A creative reviewer has one saying that nobody who looks under 25 may appear, and he was about to add a second model call just for such questions. The content moderation pipeline in the Claude Cookbook guide "Content policy enforcement with Claude" handles them as derived fields, which are judgments the model makes during extraction. They ride along as ordinary fields of the structured output schema, marked by a description that starts with `JUDGMENT:`.

The value `null` has a fixed meaning: "genuinely can't tell", never "didn't bother". In the guide's synthetic sportsbook ad, the extraction output included these two fields:

```json
{
  "people_depicted": false,
  "depicted_person_apparent_under_25": null
}
```

The second one is the judged field, returned in the same single call as the rest.